**Git worktrees don't work well with our repo. Can Claude Code background jobs skip them?**

Yes. Set `worktree.bgIsolation` to `"none"`, and background jobs edit the working copy directly:

```json
{
  "worktree": {
    "bgIsolation": "none"
  }
}
```

That value is intended for your case, a repository where git worktrees are impractical. It replaces the default, `"worktree"`, under which Claude Code blocks `Edit` and `Write` under the background session's current directory in the main checkout until the session calls the `EnterWorktree` tool. The key works in user, project, local, or managed settings, so placing it in the project's `.claude/settings.json` is an option for a single repository.